An infrastructure engineer stores every key in a secret manager. His current workaround is to read the Claude API key, export it as an environment variable, run one command and then remember to unset it. He would rather the key never touched the environment.

The `ant` CLI, the official command-line tool for the Claude Platform, has a flag for this: `--api-key-stdin`. It makes `ant` read the API key from standard input, so the secret manager's output can be piped straight in:

```sh
op read op://vault/anthropic/api-key | ant --api-key-stdin models list
```

Here `op read` prints the stored key, the pipe hands it to `ant`, and `models list` is the command that runs with it. He doesn't need to set `ANTHROPIC_API_KEY` at all.